**single-cell-rna-qc example: filtering on MT% only**

The single-cell-rna-qc skill in Anthropic's Bio-Research plugin (anthropics/knowledge-work-plugins) gives an example that filters only on mitochondrial percentage (MT%), using functions from `qc_core.py`:

```python
adata = ad.read_h5ad('input.h5ad')
calculate_qc_metrics(adata, inplace=True)

# Only filter high MT% cells
high_mt = apply_hard_threshold(adata, 'pct_counts_mt', 10, operator='>')
adata_filtered = filter_cells(adata, ~high_mt)
adata_filtered.write('filtered.h5ad')
```

Here `ad` is anndata. The mask `high_mt` flags cells above 10, and `~` inverts it so those cells are removed.